A 400 from the Claude Enterprise sign-out endpoint, with a message that names a beta value, is what a request gets when it lacks the beta header. `POST /v1/organizations/users/{user_id}/sign_out` is in beta in the Admin API, so each call must carry it. Callers using the SDK or the `ant` CLI have it sent for them. Those whose SDK or CLI version lacks the endpoint can make the HTTP request directly and include this line:

```
anthropic-beta: admin-user-sign-out-2026-10-08
```